# How to manage datasets through the BigQuery REST API

The bigquery plugin is one of the per-service plugins in claude-tag-plugins, Anthropic's repository of plugins that connect @claude to common SaaS services. Its bigquery-api skill lists the BigQuery REST endpoints in a reference file called `api.md`, including the dataset operations below. In the paths, `{p}` is the project and `{d}` is the dataset.

**Prepare the request.** Prefix each path with `https://bigquery.googleapis.com/bigquery/v2`. Like most BigQuery endpoints, these are project-scoped. Send `Authorization: Bearer ${BQ_TOKEN}` every time; a placeholder suffices because the runtime injects the value. Add `Content-Type: application/json` whenever the request has a body.

**List what exists.** Call `GET /projects/{p}/datasets`. Use `all` to include hidden datasets, `filter` in the form `labels.key:value` to select by label, and `maxResults` with `pageToken` to page.

**Inspect one dataset.** `GET /projects/{p}/datasets/{d}` returns its `location`, `defaultTableExpirationMs`, `labels` and `access[]`, the ACLs.

**Create one.** Send `POST /projects/{p}/datasets` with a body of this shape:

```
{"datasetReference":{"projectId","datasetId"},"location":"US","description","defaultTableExpirationMs","labels"}
```

**Change it.** For a partial update, send `PATCH /projects/{p}/datasets/{d}` with only the fields that change. To replace the dataset resource in full, use `PUT` on the same path.

**Delete it.** Call `DELETE /projects/{p}/datasets/{d}`. Adding `deleteContents=true` drops the dataset's tables as well.